A law office manager remembers a certain meeting app as something that turns speech into text. A colleague suggests adopting it, and she asks whether it is meant to do anything beyond keeping a written record.

The app is Otter, and its Director of Product Management, Richard Tasker, addressed the point in Anthropic's case study on Otter's use of Claude. He said: "Otter is no longer just a transcriber. While being a system of record for conversations is great, it's evolving into an assistant that helps you do your job better and get work done faster."

Tasker keeps the record-keeping role and calls it valuable, while describing the move toward an assistant as still under way. The case study connects this to a challenge organizations face: turning the flood of daily conversations into lasting institutional knowledge.